**Q: My "percent of cap used" calculation for Claude Enterprise members crashes on some rows. What's the right logic, and can't the server do this for me?**

It can't: the Spend Limits API has no server-side filter for this ratio, so the calculation stays in your code. The likely cause of the crash is dividing by a cap that isn't a positive number. Handle rows from `GET /v1/organizations/spend_limits/effective` by their `amount`:

- Positive cap: compute `period_to_date_spend / amount` and flag the member at or above your threshold, for example 80 percent.
- `"0"` (included usage only): skip the division and treat the member as already at-limit.
- `null` (unlimited): there is no cap to divide by.

Both fields are decimal strings in minor units, so parse them first.